After Marco edited his settings to stop Claude Code from adding credit lines to his commits, his desktop behaved as intended. On an older laptop with the same file, all of his other preferences vanished too.

He had written this:

```json
{
  "attribution": false
}
```

Setting Claude Code's `attribution` key to `false` turns off three things at once: the commit trailer, the pull request text and the session link. That value requires Claude Code v2.1.281 or later. Earlier versions reject it and skip the whole user, project or local settings file that holds it, which is why the laptop lost unrelated settings.

Marco can bring the laptop to v2.1.281 or later. Otherwise he can use the object form, setting `commit` and `pr` to empty strings and `sessionUrl` to `false`, which is the form meant for files that earlier versions also read.